A clinical operations lead attaches a study protocol to a forecast run. The document has no PubMed number, no DOI and no identifier of any other kind, and he asks how facts drawn from it can be credited.

The Clinical Trial Forecast skill in Anthropic's anthropics/life-sciences repository requires an inline citation for every fact, and it has a form for this case. A run keeps its documents, such as papers, protocols and regulatory documents, under `sources/docs/`, listed in `sources/INDEX.tsv`. An attached document with no identifier of its own is cited by its path:

```
[URL sources/docs/<name>]
```

Here `<name>` is the file's name in that folder. The form reuses the bracketed URL citation, with the local path in place of a web address. The path form applies only to attached documents that lack their own identifier.